`filesystem.default` in Anthropic Sandbox Runtime (srt) takes `"deny"` or `"allow"` and falls back to the top-level `default`. It decides whether a path that no list names is writable, and reads are allowed either way. With `"allow"`, available on macOS and Linux, `denyRead` and `denyWrite` apply while the mandatory deny paths do not. Anything that must stay as it is therefore has to be listed, such as the embedder's own settings or the folder of a socket whose server runs what it is sent.